Compaction works on the server side of the Claude API: it condenses the earlier part of a long conversation into a summary without the application writing that summary. It starts automatically when a request's input tokens reach the compaction trigger, which defaults to 150K. The feature is in beta and is restricted by model. It covers Fable / Mythos 5/5.1/5.2, Opus 4.6 and later, and Sonnet 4.6 and later. The API returns a `compaction` block that the client must send back on later requests.